**lessons.md**

`lessons.md` is a markdown file in Anthropic's CI on-call setup, which is built on Claude Tag. It is a running log of every incident the team has resolved, recording what happened, the root cause, the fix and the gotcha worth remembering. Claude appends to it automatically. Sachin Malhotra's August 18, 2026 article says every new investigation starts by reading the file, so Claude's first hypothesis starts with what has happened recently.